**Q: If the Claude Platform docs don't mention a resource type, does that mean the Anthropic Terraform provider lacks it?**

Not necessarily. The provider has more resource types than the Claude Platform docs cover. The complete list is on the Terraform Registry, under `anthropics/anthropic`:

```text
https://registry.terraform.io/providers/anthropics/anthropic/latest/docs
```

Check there before deciding that something is unsupported. The Registry is also where each resource has a reference page with its arguments and attributes, which is what you need when writing a block for, say, `anthropic_workspace` or `anthropic_federation_rule`. Some Admin API areas, such as Developer API keys, invites and usage reports, are meant to be called directly through the Admin API.